A publishing house's finance lead asks why the Claude cost report has a large unassigned line. The developer needs to explain what it contains.

The report comes from the Usage and Cost Analytics API, grouped by project and project tag (beta, header `analytics-usage-cost-2026-08-24`). Project tags are key-and-value labels on projects. A row with no project ID has no tag value either, and what it holds includes:

- Usage outside a project, even if its chat or session has a tag.
- Usage from products that don't record a project.
- Most usage from before reporting by project was available to the organization.
- Some usage that had no project assigned when it occurred, though its session has a project.

So an editor's tagged chat outside any project still lands in this row. These rows are expected, and the developer should keep them when adding up the total.